A retired engineer follows a handful of prediction market traders as a hobby. He would like to see when several of them back the same outcome, and he is unsure whether an assistant could add or drop traders from his list without his permission.

The watchlist in the Polywhaler plugin for Claude shows the wallets that he follows and where they agree, which answers his first wish. He can ask Claude where his followed wallets agree.

Changing the list is a separate matter that depends on his consent. Claude can also follow and unfollow wallets for him, but only if he allows it when he connects the plugin. The choice is made at connection. The watchlist is also the one exception in the plugin: apart from it, every Polywhaler tool is read only.